**Q: The MCP server I want to use says it handles both old and new protocol versions. My client only does the `2026-07-28` style with no handshake. Do I need to add `initialize` just for this server?**

You don't. The Model Context Protocol calls such a server dual-era: it supports modern versions (per-request `_meta`, `2026-07-28` and later) and legacy versions (the `initialize` handshake, `2025-11-25` and earlier). A modern client works with it as is. Calling `server/discover` up front is optional. When the version you request isn't supported, the server returns `UnsupportedProtocolVersionError`, and your client retries with a version both sides support. The server then serves your client statelessly according to that version.